The monthly recap in Claude, found on the Reflect page for Free, Pro, Max and Ultra users who have memory on, breaks down the topics you brought to Claude over a period. Sensitive or distress-related topics get different treatment: the recap is designed not to lead with them and not to itemize them with counts or percentages. Where appropriate, support resources are shown alongside the recap.